**Custom model IDs and the context window in Claude Code**

A custom model ID, for example an alias used with an LLM gateway, can lead Claude Code to assume a context window size that is wrong for the model behind it. This matters because the point at which Claude Code automatically compacts a conversation into a summary depends on the model and configuration. The assumption is not permanent: the window can be corrected for a gateway or custom model ID.